Launch day for `claude-fable-5-2` was November 9, 2026, and the Claude Platform release notes for that date reported that a research preview feature now supported the model. Developers working with that preview could therefore choose Claude Fable 5.2 from the start of its availability. The research preview in question was Dreams.